Priyamvada wrote one input check for an admin tool: every identifier must look like a UUID, or the form refuses it. Now the form rejects each role identifier her coworkers paste in, and those values all start with letters and underscores.

Her check is too broad for the Claude API's Get Compliance Role endpoint, `GET /v1/compliance/organizations/{org_uuid}/roles/{role_id}`. Its two path parameters are both strings, but they come in different formats. `org_uuid` is the organization's UUID, so the UUID check suits that field. `role_id` is a tagged ID, an identifier that begins with a readable prefix, such as `rbac_role_abc123`. A longer example of the same kind is `rbac_role_01SGBg3kEnZrdsVR2QmyJbvD`.

The fix is to apply the UUID rule only to the organization field and let the role field accept tagged IDs, passing the whole value, prefix included, into the URL.